**Replacing the card on a web-purchased Claude subscription**

After her bank issued a new debit card, a high school chemistry teacher wonders whether she must cancel Claude Pro and sign up again so that the right card is billed. Cancelling is unnecessary, because card and billing details on Pro, Max, and Ultra subscriptions purchased on the web can be edited in place.

1. Click your initials or name in the lower left corner, select "Settings", and go to Settings > Billing.
2. Click "Update" next to the default payment method.
3. Enter the new card or billing details.
4. Click "Update" to save.

The new card becomes the default payment method and is charged the next time the subscription renews. Her previous card stays saved until she removes it. Subscriptions bought through Claude for iOS or Claude for Android are updated in the app store account.